A mobile developer maintains an Android app for remote music lessons. She is reviewing how it tracks who is in a lesson and whose picture, sound or shared screen is showing, including when a student drops and returns or switches devices.

The Video SDK Android runbook in the partner-built Zoom plugin (Anthropic's `anthropics/knowledge-work-plugins` repository) covers this under "Confirm Event/State Handling," with three pieces of advice for a Zoom Video SDK Android app.

Participant state should be keyed by user/session IDs. Subscribe and unsubscribe transitions, the moments when the app starts or stops receiving a stream, should be reconciled for video, audio and share streams. Reconnect and device-change events should be treated as first-class state transitions.

For her review, that means checking what her participant records are keyed on, following each of the three stream types through subscribing and unsubscribing, and confirming that reconnects and device changes update state too.